**So the diff mod in Claude Code uses the engine's own clock and session calls for timing and context, correct? Which ones exactly?**

Correct. On `$`, the engine object that a mod's hook functions receive, the `diff` mod makes three clock calls: `clock.after`, `clock.every` and `clock.now`. It makes four session calls as well: `session.cwd`, `session.id`, `session.messages` and `session.root`. The mod, which shows the session's uncommitted changes under `/diff`, has timed behaviour of its own: while the pane is open it polls the repository's HEAD, and it waits after a slow fetch. It also reads the transcript from its `session.start` hook, to open the pane for a resumed session whose turns edited files.